**Q: I was told an unapproved `` !`command` `` always kills a Claude Code skill. Is that true in auto mode too?**

Not in most cases. In auto mode, an injected command that would otherwise need your approval doesn't abort the invocation. The skill loads with an instruction telling Claude to run that command first, and Claude's own call then goes through auto mode's usual checks.

Two situations still abort in auto mode. One is a forked skill (`context: fork`, which runs in a subagent) that sets the `agent` field. The other is a session where Claude doesn't have the shell tool that runs injected commands. What you heard describes behavior outside auto mode, where any permission result other than allow aborts the invocation. A command matched by a deny rule aborts it as well.